**Q: A teammate asked for my MCP Inspector setup. I heard it strips out all credentials, so can I commit `mcp.json` without looking?**

Check the headers first. MCP Inspector v2 does keep credentials such as OAuth tokens, client secrets and stdio `env:` values out of `mcp.json`, `client.json` and `oauth.json`. It holds them in a separate secret store so that those three files can be shared, committed or synced without leaking them.

The exception is `headers`. The Inspector doesn't treat them as secrets and saves them in `mcp.json` exactly as you typed them. If a server entry has a header containing an API key or a static `Authorization` value, that credential is in the file and will go into your commit.